After a reorganization at a furniture delivery firm, a backend developer must review the routing settings kept for support agents, add a new set and retire an old one, all from code.

Agent routing profiles in the Zoom Contact Center API have five operations across two paths. The Zoom plugin for Claude (anthropics/knowledge-work-plugins) inventories them:

```
GET    /contact_center/agent_routing_profiles
POST   /contact_center/agent_routing_profiles
GET    /contact_center/agent_routing_profiles/{agentRoutingProfileId}
PATCH  /contact_center/agent_routing_profiles/{agentRoutingProfileId}
DELETE /contact_center/agent_routing_profiles/{agentRoutingProfileId}
```

On the short path, GET lists profiles (`Listagentroutingprofiles`) and POST creates one (`Createanagentroutingprofile`). With `{agentRoutingProfileId}` added, GET reads a profile (`getAgentRoutingProfile`), PATCH updates its details, and DELETE removes it (`Deleteanagentroutingprofile`). He lists first, creates the new profile, then deletes the old one by its ID. The base URL is `https://api.zoom.us/v2`.